Reacting to a working directory that joins a Claude Code session partway through became possible on July 24, 2026, with version 2.1.219. Whether a user ran `/add-dir` or an SDK client sent the `register_repo_root` control request, a hook fired once the new directory had been registered. The name of that hook is `DirectoryAdded`.